**Q: To turn down a spend limit increase request in the Go SDK, I figured I'd just delete it. But I can't find a delete method. Am I missing something?**

Rejecting a request is done with `Deny`. In the Anthropic Go SDK, the beta service `client.Beta.Organization.SpendLimits.IncreaseRequests` offers `Get`, `List`, `Approve` and `Deny`, and `Deny` is a POST call: POST /v1/organizations/spend_limit_increase_requests/{spend_limit_increase_request_id}/deny.

```go
var body anthropic.BetaOrganizationSpendLimitIncreaseRequestDenyParams
req, err := client.Beta.Organization.SpendLimits.IncreaseRequests.Deny(ctx, spendLimitIncreaseRequestID, body)
```

Its arguments are a context, the request ID string and an `anthropic.BetaOrganizationSpendLimitIncreaseRequestDenyParams` body. You get back `(*anthropic.BetaSpendLimitIncreaseRequest, error)`, the same request type that `IncreaseRequests.Get` returns.